**Worked example: estimating token use for a research agent on Claude Fable 5**

A team is moving a research agent to `claude-fable-5` on the Claude API. The agent uses web search, web fetch and the advisor tool.

**Prompt size.** The prompt measured 20,000 tokens on a model older than Claude Opus 4.7. Claude Fable 5, like Claude Mythos 5, uses the tokenizer introduced with Claude Opus 4.7, which produces roughly 30% more tokens for identical text. A first estimate is 20,000 × 1.3 = 26,000 tokens. Content and workload shape move the real figure, so the team replaces the estimate with a measurement from the token counting API, passing `model: "claude-fable-5"`.

**Refused requests.** Suppose that 10 of 1,000 requests come back with `stop_reason: "refusal"` before Claude generates anything. The Claude API has not billed such requests since June 2, 2026, so these 10 add nothing. If the team opts in to the `fallbacks` parameter, which launched in beta on the Claude API and Claude Platform on AWS, any request that is re-run on another model is billed at that fallback model's rates. The parameter isn't supported on the Message Batches API.

**Advisor output.** The agent needs only short advice. Setting `tools[].max_tokens` on the advisor tool definition caps what the advisor model writes per call, cutting both output token cost and latency.

**Response contents.** The team also adopts `web_search_20260318` and `web_fetch_20260318`. Their `response_inclusion` parameter, which needs no beta header, drops consumed result blocks from the API response.